"How many of these can one person run?" an engineering manager at a travel booking company asks after watching a colleague open eight terminals, each with Claude Code working on a different task. She has to set guidance for twelve engineers by Friday.

Anthropic's AI-native SDLC playbook, published on August 21, 2026, calls two or three parallel sessions a sensible starting point for an engineer. A parallel session is another full Claude Code instance working a separate task in its own git worktree. The playbook gives no fixed maximum. It says the practical ceiling is how many streams of work one person can review properly, since the engineer's job is steering and reviewing all of them.

Her guidance can follow that rule directly: begin at two or three, and add another session only while review is keeping up.